Using Claude Fable 5.2 as an orchestrator means letting it plan the work and direct other models, a setup in which early testers had good results. Delegation can shorten work that runs well in parallel. The trade-off is spending: subagents can account for a large part of what a session costs, so a developer should find out which model the harness's subagents use by default.